**Porting notes: moving a web tool configuration out of Python**

This Claude Managed Agents definition (beta header `managed-agents-2026-04-01`) is being rewritten for the Java, PHP, C# and Go SDKs:

```python
agent = client.beta.agents.create(
    name="Market Scout",
    model="claude-opus-5-6",
    tools=[{
        "type": "agent_toolset_20260401",
        "configs": [
            {"name": "web_search",
             "allowed_domains": ["arxiv.org"],
             "user_location": {"type": "approximate", "country": "US",
                               "timezone": "America/Los_Angeles"}},
            {"name": "web_fetch",
             "blocked_domains": ["ads.example.com"],
             "max_content_tokens": 50_000},
        ],
    }],
)
```

The names change as follows.

| Python | Java, PHP | C#, Go |
| --- | --- | --- |
| `allowed_domains` | `allowedDomains` | `AllowedDomains` |
| `blocked_domains` | `blockedDomains` | `BlockedDomains` |
| `max_content_tokens` | `maxContentTokens` | `MaxContentTokens` |
| `user_location` | `userLocation` | `UserLocation` |
| `permission_policy` | `permissionPolicy` | `PermissionPolicy` |

The rules stay the same in every language. Keep the location object, which localizes results and mirrors the Messages API `user_location` fields, on the search entry. Keep the token cap, a positive integer limiting fetched page content in the context, on the fetch entry.

Using an allowlist for search and a blocklist for fetch is legal because the one-list limit counts per entry. Setting both on a single entry returns `Only one of allowed_domains or blocked_domains may be set.` Either list holds 1 to 64 unrepeated domains of 1 to 255 characters.

Correct spelling does not guarantee acceptance, since three checks depend on the search and fetch providers. The API refuses an allowed domain that Anthropic's crawler may not access, a time zone that is not a valid IANA name, and an unsupported country, whose message ends in `user_location.country: not a country the search provider supports`.